**Test plan: expected rejections for code running in a `limited` cloud sandbox**

Scope: Claude API calls made from a `limited` (network-restricted) cloud sandbox in Claude Managed Agents, a beta feature. Each case states the response that error-handling code should be prepared for.

**Status 400 cases**

1. A Messages API request redeems a fallback credit. Expect a message containing `cannot be redeemed from a sandbox with restricted network access; retry without it`. Acceptable handling: move the call out of the sandbox, or send the request again without the credit. Code built on Claude Code or the Claude Agent SDK needs no retry logic for this, because both resend without the credit automatically.
2. The same retry in best-effort mode. Expect no 400 for the credit. A retry that has no appended assistant message runs at the normal price.
3. A request validates an `mcp_oauth` vault credential. Expect `Requests sent from a sandbox with restricted network access are not allowed to validate a credential.` at the start of the message.
4. Any other restricted call listed with 400. Expect `Requests sent from a sandbox with restricted network access are not allowed to use this endpoint.`

**Vault cases with status 403**

Case 3 is one of four vault messages. The remaining three arrive as 403:

5. Another organization owns the key.
6. A credential request sets something disallowed in `auth`.
7. The request creates or updates a vault or vault credential. Its text begins like case 4, so assertions must check the status as well.

Pass criterion for cases 3 to 7: the handler reports that the call must run outside the sandbox.